Excess whitespace appears below section titles in a Word document when the horizontal rule is its own paragraph, because that paragraph brings its own before and after spacing. Attaching the line to the heading as a docx-js bottom border avoids this:

```javascript
paragraph.borders.bottom = { style: BorderStyle.SINGLE, size: 1, color: "CCCCCC" }
```

With 0pt after the header, the rule sits tight against the text; 12pt precedes the header and 4pt precedes the following content. This approach, which also excludes `thematicBreak`, is required by the tear-sheet skill in the S&P Global plugin of Anthropic's anthropics/financial-services repository.